**Runbook: staging the live connection test for Workload Identity Federation**

The last step of the Claude Console's **Connect workload** wizard is timed, so prepare the workload first. Workload Identity Federation (WIF) lets that workload swap its identity provider's JWT for a short-lived Claude API token.

**Beforehand.** Place this Python SDK script where the workload runs, and fill in your organization ID.

```python
from anthropic import Anthropic, WorkloadIdentityCredentials, IdentityTokenFile

client = Anthropic(
    credentials=WorkloadIdentityCredentials(
        identity_token_provider=IdentityTokenFile(
            "/var/run/secrets/anthropic.com/token"
        ),
        federation_rule_id="fdrl_...",
        organization_id="00000000-0000-0000-0000-000000000000",
        service_account_id="svac_...",
        workspace_id="wrkspc_...",
    ),
)

message = client.messages.create(
    model="claude-opus-5-6",
    max_tokens=1024,
    messages=[{"role": "user", "content": "Reply with one word."}],
)
print(next(block.text for block in message.content if block.type == "text"))
```

**In the Console.**

1. Open `platform.claude.com/keys/workload-identity` and select **Connect workload**.
2. Choose the identity provider.
3. Enter the issuer configuration, the match conditions for incoming JWTs, and names for the service account and federation rule.
4. Verify the issuer if you wish.
5. Continue to the connection test. The wizard creates the issuer, service account and rule, then listens 15 minutes for a successful exchange.

**During the window.** Copy the new `fdrl_...` and `svac_...` IDs into the script and run it. Those two IDs and the organization ID belong in every exchange request; the `wrkspc_...` ID is added when the rule covers more than one workspace.

**If time runs out.** All three resources remain. Rerun the test from the federation rule's detail page.

**Later changes.** The Admin API manages the same resources programmatically.